**Q: Our services aren't in Python. Before rewriting the Claude resize calculation, what does the search do and what could go wrong in translation?**

Here is the Python logic that runs once an image fails `fits`, the test for both the edge and visual-token limits, inside `resized_size(width, height, max_edge, max_tokens)`:

```python
def fits(w, h):
    return (math.ceil(w / 28) * 28 <= max_edge and math.ceil(h / 28) * 28 <= max_edge
            and math.ceil(w / 28) * math.ceil(h / 28) <= max_tokens)

if height > width:
    h, w = resized_size(height, width, max_edge, max_tokens)
    return w, h
aspect = width / height
lo, hi = 1, width  # lo always fits; hi never fits
while lo + 1 < hi:
    mid = (lo + hi) // 2
    if fits(mid, max(round(mid / aspect), 1)):
        lo = mid
    else:
        hi = mid
return lo, max(round(lo / aspect), 1)
```

Portrait images recurse with the sides swapped; the rest binary-search for the widest size that fits. The trap is `round()`: Python sends exact halves to the even neighbor (2.5 becomes 2), as the Claude API does, so your port must too. Limits are 2576/4784 for Claude 4.7 and later, 1568/1568 otherwise.